When an activity needs a Privacy Impact Assessment (PIA) or a mandatory data protection impact assessment (DPIA), the team needs to know what must happen first and who owns it. A conditions table with requirement, owner and a ☐ done box records this. Sample entries include a full-format DPIA, a legitimate interest assessment and a pre-launch privacy policy update (Privacy counsel), data protection officer consultation (DPO), a vendor data processing agreement (Privacy / Legal), a tested consent mechanism (Product), and rights-process coverage of the new data category (Privacy / Product). Claude produces this table under `/privacy-legal:use-case-triage` in Anthropic's claude-for-legal repository.